**Two edge cases in tab reporting: zero tabs open, and several tabs with none flagged as focused. Allowed?**

The first is allowed and the second isn't. In Claude's browser use tool (`browser_toolset_20260801`), the `tabs` array of the `browser_state` content block is the full inventory of tabs open after the call, not a delta. It may be empty. Whenever it holds any entries, exactly one of them must carry `"active": true`, so both zero active tabs and two active tabs break the rule. A valid two-tab report looks like this:

```json
{
  "type": "browser_state",
  "tabs": [
    {
      "tab_id": "tab-1",
      "title": "Documentation",
      "url": "https://example.com/docs",
      "active": true
    },
    { "tab_id": "tab-2", "title": "Pricing", "url": "https://example.com/pricing" }
  ]
}
```